**`CLAUDE_CODE_OVERLOADED_RETRY_MAX_DELAY_MS`**

`CLAUDE_CODE_OVERLOADED_RETRY_MAX_DELAY_MS` is the ceiling, in milliseconds, on Claude Code's backoff between retries of a request that the API rejects with a `529` overloaded error. It defaults to 32000 and can be raised to 300000, so that later retries keep spreading apart when the API is at capacity. The variable requires Claude Code v2.1.296 or later, and values above 64000 require v2.1.323 or later. It does nothing when `CLAUDE_CODE_RETRY_WATCHDOG` is `1` or the rejected request was sent in fast mode.

```bash
export CLAUDE_CODE_OVERLOADED_RETRY_MAX_DELAY_MS=64000
```